**Q: How big was the final latency test in the Claude Cookbook, and why is Haiku 5.5 at low effort missing? I'd expect it to be a top candidate for speed.**

The final multivariate test in the latency optimization guide (November 2, 2026) had 32 settings. Two agent-loop options, prefetch and bigger pages, were each on or off, giving four combinations. Those were crossed with eight model settings: Haiku 5.5 at medium and high effort, Sonnet 5.5 at every effort, and Opus 5.5 with fast mode at every effort. Every setting ran on all 154 tasks for three rounds. Haiku 5.5 at low effort was excluded on accuracy. It scored 90.4%, too far below the 95% bar for a loop change to close the gap.